**Filesystem options in a hardened Docker container for an agent**

These `docker run` options control where Claude Code or an Agent SDK application can write:

```bash
docker run \
  --read-only \
  --tmpfs /tmp:rw,noexec,nosuid,size=100m \
  -v /path/to/code:/workspace:ro \
  agent-image
```

`--read-only` makes the container's root filesystem immutable, which prevents the agent from persisting changes. `--tmpfs /tmp:...` adds a writable temporary directory that is cleared when the container stops. `-v /path/to/code:/workspace:ro` mounts code read-only, so the agent can analyze it but not modify it. Avoid mounting sensitive host directories such as `~/.ssh`, `~/.aws`, or `~/.config`.